**That dated string looks like an API version. Is it?**

*Saw `managed-agents-2026-04-01` in a teammate's setup notes for webhooks and took it for a version number of the regular Claude API. Right?*

Not quite: it's a beta header. On the Claude API, beta headers are the way you reach experimental features and new model capabilities ahead of the point when they become part of the standard API. So that string signals something that still sits outside the standard API. In this case it is Claude Managed Agents, whose webhooks are in beta on every model and list `managed-agents-2026-04-01` as their required beta header. Your teammate's notes include it because the feature requires it.